**When streaming from the Claude API, where do I pick up the message ID, and why is the first text block empty?**

The ID arrives in `message_start`, the first Server-Sent Event (SSE) of a Claude Messages API stream. That event carries the `message` object, with an `id` like `msg_...` and `"type":"message"`. The empty block is expected: `content_block_start` opens a block, giving its `index` and an empty `content_block`.

```
event: message_start
data: {"type":"message_start","message":{"id":"msg_...","type":"message",...}}

event: content_block_start
data: {"type":"content_block_start","index":0,"content_block":{"type":"text","text":""}}
```

From the second event you learn that block 0 is a text block. Its words come afterward, in `content_block_delta` events.